Parsing a Claude model's `id` to work out which family it belongs to is the wrong approach. The Claude Models API states the grouping outright for each model: `opus` for both Claude Opus 4.6 and Claude Opus 4.5, and `null` where a model has no line. Code that groups models, as a model picker does, shouldn't assume a fixed list of values, because more lines might be added by Anthropic. The field that holds this value is `line`.